"Archive inactive sessions" is a setting for Claude Code in VS Code, new in version 2.1.265. It controls automatic archiving: a session that has been inactive for a set period is archived without the user doing it by hand. The period defaults to 14 days.